Students in a systems-programming course use a lab assistant built on `claude-opus-5-5`. The instructor wants any refused question answered by a second model at the lower retry price, and wants to see which model produced the final reply.

This is the basic fallback credit flow (beta, Messages API) in the Python SDK:

```python
client = anthropic.Anthropic()
messages = [{"role": "user", "content": "How do I prevent buffer overflows in C?"}]


def send(model, messages, token=None):
    return client.beta.messages.create(
        model=model,
        max_tokens=1024,
        cache_control={"type": "ephemeral"},
        messages=messages,
        fallback_credit_token=token or anthropic.omit,
        betas=["fallback-credit-2026-07-01"],
    )


response = send("claude-opus-5-5", messages)
details = response.stop_details
if details and details.type == "refusal":
    token = details.fallback_credit_token
    response = send("claude-opus-4-8", messages, token)
print(response.model)
```

The condition confirms that `stop_details` exists and marks a refusal. The same messages then go to `claude-opus-4-8` with the token, which must be redeemed within 5 minutes. The last line prints the model for the final response. Some refusals have no token, in which case the retry goes without the credit.